**Decision guide: save Zoom raw frames to a file, or convert them to RGB?**

An application that receives raw YUV420 frames from the Zoom Video SDK on Windows has two routes in the raw capture example of the partner-built Zoom plugin (anthropics/knowledge-work-plugins). YUV420 stores brightness (Y) separately from color (U and V).

**If you want to watch a recording afterward, write the planes to a `.yuv` file.** That file carries no headers, so the player has to be given the format explicitly. For 720p frames the command is:

```cmd
ffplay -video_size 1280x720 -pixel_format yuv420p -f rawvideo video.yuv
```

**If you need an MP4, write the same file and convert it with FFmpeg.** The example encodes a 720p capture with `libx264`:

```cmd
ffmpeg -video_size 1280x720 -pixel_format yuv420p -framerate 30 -f rawvideo -i video.yuv -c:v libx264 output.mp4
```

**If you need real-time display from raw frames, convert each one to RGB.** Two details apply. First, the example stores pixels in BGR order, the Windows format: at offset `yIndex * 3`, where `yIndex` is the pixel's position in the Y plane, it writes blue, then green, then red. Second, the buffer of width × height × 3 bytes should be pre-allocated as a member of your `IZoomVideoSDKRawDataPipeDelegate` and replaced only when the needed size changes:

```cpp
unsigned char* m_rgbBuffer = nullptr;
int m_bufferSize = 0;

void onRawDataFrameReceived(YUVRawDataI420* data) override {
    int size = data->GetStreamWidth() * data->GetStreamHeight() * 3;
    if (size != m_bufferSize) {
        delete[] m_rgbBuffer;
        m_rgbBuffer = new unsigned char[size];
        m_bufferSize = size;
    }
}
```